Hello World is the getting-started example in Anthropic's `anthropics/claude-agent-sdk-demos` repository. It is kept simple, and its purpose is to help you understand the basics of the Claude Agent SDK. The code is in the `hello-world` directory, which has its own setup instructions. As with every demo in the repository, Hello World is intended for local development only and should not go to production or be used at scale.